Marco builds custom furniture and keeps very large studio photos on his desktop. He wants one placed in a Canva graphic, but the upload starts in the background and then ends without finishing.

The canva-creator skill of Anthropic's small-business plugin covers this under `JOB_FAILED` in its Canva Connect API reference. The code means that an asynchronous job failed. Such a job is one that Canva starts and the caller polls until it completes; asset uploads, autofills and exports all work this way. An upload, for example, is polled with:

```
GET /asset-uploads/{job_id}
```

The fix is to check `job.error.message`. The reference names an oversized asset as a common cause, so Marco's file size deserves a look: uploads have a maximum of 100 MB, and the supported types are `image/jpeg`, `image/png` and `image/webp`. Size is a common cause and not a certain one, so the message should still be read.